Claude Tag monitors the Slack channels at Carvana where production monitoring warnings show up, and it begins investigating them automatically. The retail science, verification, and wholesale platform teams all get their initial alerts through Slack. Alex Devkar, SVP of Engineering and Analytics at the online car retailer, said in Anthropic's case study: "Our teams are using Claude Tag to move from a production alert in Slack to investigation, a pull request, human review, and ultimately resolution."